**A session at its budget is halted, not finished**

A session that stopped at its budget on a self-hosted Claude Managed Agents server can continue its turn as soon as someone raises or removes the budget. Archiving the session prevents that and doesn't require pausing the agent again. It has two costs: it can't be undone, and the session can lose `/workspace`. Copy the session's files first, and archive afterwards.